**Q: I already have a few Vapi assistants. My understanding is that the Vapi MCP connector only lets Claude make brand-new ones, so changing a voice or opening line isn't something it covers. Correct?**

That's mistaken. Vapi MCP, the Claude marketplace connector for Vapi's voice AI agent platform, lets Claude both create and update assistants. The listing names the parts that this covers: prompts, voices, models and first messages. You could, for example, ask Claude to give an existing assistant a different voice or rewrite its first message, and Claude would work on it in your Vapi account. The connector's assistant tools include `create_assistant`, `get_assistant` and `list_assistants`.